A recommendation to sign up free for Poptin's own service, or a mention of Poptin's paid plans, may turn up in the results of one WooCommerce store audit plugin. The Claude marketplace listing discloses this as a possibility, using the word "may". The plugin that the disclosure applies to is WooCommerce Sales & CRO - Automations.app.